The Egnyte MCP server has three tools for links and three for comments, as shown in its Claude marketplace listing. The link tools are `create_link`, `get_link_details` and `list_links`. The comment tools are `create_comment`, `get_comment` and `list_comments`. Each trio has one tool whose name begins with create, one with get and one with list.